**Q: Why does Anthropic need to hold on to usage data for models like Claude Fable 5.1? Couldn't it check each request as it arrives and be done?**

Checking one request at a time isn't enough for these models, because some forms of misuse only become detectable across many requests. Claude Fable 5.1 is a Covered Model, meaning a Claude model that Anthropic has designated for additional safeguards because its capabilities are a substantial step up from prior generations and create elevated risk if misused.

Covered Models therefore require safeguards that operate over a retained window of usage data rather than on a single request. By default, prompts and completions are kept for at least 30 days.